**Q: What comes back after I successfully post a new skill version to the Claude API?**

The beta Create Skill Version endpoint, `POST /v1/skills/{skill_id}/versions`, returns a `BetaSkillVersion` object. An example response with HTTP status 200 looks like this:

```json
{
  "id": "id",
  "created_at": "2024-10-30T23:58:27.427722Z",
  "description": "description",
  "name": "name",
  "skill_id": "skill_01JAbcdefghijklmnopqrstuvw",
  "type": "skill_version"
}
```

This example has six fields: `id`, `created_at`, `description`, `name`, `skill_id` and `type`. The `created_at` field holds a timestamp, and `type` has the value `"skill_version"`. The values `"id"`, `"description"` and `"name"` are placeholders. Avoid depending on the shape of the `skill_id` value shown, because the format and length of skill IDs may change over time.